Custom phone widgets are a Claude feature that Anthropic announced in the update "Make your own phone widgets with Claude." A user asks Claude to build a widget, and it can be made for the Home Screen of an iPhone, an iPad, or an Android device. The feature is in beta and is available on Pro, Max, and Ultra plans. Getting started requires updating the Claude app.